# Operations note: Cowork (local mode) across a member's time in a HIPAA-configured organization

This note follows a member of a Claude Enterprise organization with the HIPAA configuration applied. Cowork (local mode) runs in Claude Desktop on the member's macOS or Windows computer, and its task data is stored there.

**First sign-in.** The Claude Desktop policy key `forceLoginOrgUUID` names an organization. A member who signs in with an account outside it sees "This account is not approved by your enterprise admin". After sign-in, the account menu should show **HIPAA configured**, and for members with unified Claude it's the only place the label appears. If the label is absent, restart Claude Desktop and look again. Next, confirm the work account and the selected Claude Enterprise organization. Then have the Primary Owner check **Organization settings > Data and privacy** to learn whether the configuration is applied.

**Gaining Claude Code.** Ask the member to copy needed work out of their Cowork task folders before access is granted, including a move from a **Chat** seat to a **Chat + Claude Code** seat. Afterwards the computer can permanently delete tasks that have been inactive for longer than the `cleanupPeriodDays` setting, 30 days by default.

**Switching organizations.** Some restrictions persist after Claude Desktop has run under the HIPAA configuration, whichever organization the member moves to. They last until the app restarts.

**Leaving.** Cowork data stays on the computer after the member signs out of Claude Desktop and after they are removed from the organization. Wiping the computer with a device management tool removes all of it.